An internal tool for a recipe website shows past bulk tagging jobs in a table with a "Next" button. The developer wants to fetch one screenful at a time, and to know whether the button should be enabled.

Her jobs are Message Batches, asynchronous groups of Claude Messages API requests. Looping over a `list()` result in the Anthropic Python SDK runs through all pages automatically, so she needs manual pagination, which the page object supports:

```python
first_page = client.messages.batches.list(limit=20)

for batch in first_page.data:
    print(batch.id, batch.processing_status)

if first_page.has_next_page():
    second_page = first_page.get_next_page()
```

`first_page.data` holds the current page's items, which fill the table. `first_page.has_next_page()` decides the button's state, and `first_page.get_next_page()` fetches the following page. The object also offers `first_page.next_page_info()`, and `first_page.last_id` is the cursor, the marker of her position in the list.